# Review questions: command and search changes in Claude Code 2.1.144

Claude Code 2.1.144 was released on May 19, 2026. Test your recall of what it changed for everyday commands.

**1. What became of `/extra-usage`?**
It was renamed `/usage-credits`, part of a switch from the term "extra usage" to "usage credits" throughout the CLI's text. The earlier command name kept working.

**2. In 2.1.144, did choosing a model with `/model` affect new sessions?**
Not by itself. The choice was limited to the current session, and the `d` key in the model picker set a default for new ones.

**3. Did that arrangement last?**
No. Version 2.1.153 (May 28, 2026) turned it around. A `/model` selection was saved as the default for new sessions, and pressing `s` restricted a switch to the current session. Anyone who had customized the `modelPicker:setAsDefault` keybinding was told to rename it to `modelPicker:thisSessionOnly` in keybindings.json, because `s` had replaced the `d` action.

**4. Claude runs the command below and nothing matches. How did 2.1.144 report it?**

```bash
git grep "oldFunctionName"
```

The exit code 1 that means "no matches" was no longer shown as a command failure. The same held for `egrep`, `fgrep` and `git diff`.

**5. Which shell commands started to satisfy the read-before-edit check?**
File views made with `head` or `tail`. This change and the one in question 4 were meant to cut spurious tool errors during search.